**Question:** Does the no-PHI rule for Enterprise Frontier Safeguards apply only to a company's own data, or also to what it relays for customers?

**Answer:** It applies to both. Enterprise Frontier Safeguards (EFS) on Claude Platform is not a HIPAA-eligible service, and it falls outside your Business Associate Agreement (BAA) with Anthropic. Having signed a BAA therefore gives EFS traffic no coverage.

Protected health information (PHI) must not be sent to any workspace that uses EFS. A company that offers EFS to its customers gets no exception for pass-through traffic: PHI sent on a customer's behalf is prohibited in the same way as PHI of its own.